"How many megabytes do we actually get back?" an engineering lead at a logistics company asks, when a teammate proposes dropping one processor type from their Zoom-enabled Android app.

The Zoom plugin's SDK Size Optimization guide, in Anthropic's `knowledge-work-plugins` GitHub repository, cites Zoom Developer Forum figures for the size of an APK (Android install package) under different CPU architecture choices:

- No Zoom SDK: ~11 MB
- `arm64-v8a` + `armeabi-v7a`: ~97 MB
- `arm64-v8a` only: ~71 MB
- `armeabi-v7a` only: ~47 MB

The teammate's proposal is ABI filtering, which keeps only chosen architectures through the Gradle line `abiFilters 'arm64-v8a'`. The guide puts the expected saving from that line at about 26 MB, which matches the gap between the 97 MB and 71 MB figures. Even after filtering, the APK remains well above the roughly 11 MB baseline without the Zoom SDK.